**Q: I'm new to equity research and looking at Anthropic's initiating-coverage skill. When it builds the Excel model, which part is supposed to get the most care?**

Revenue. The initiating-coverage skill belongs to the equity-research plugin in Anthropic's financial-services GitHub repository, and its Task 2 workflow covers financial modeling: extracting historical financials and building an Excel model with projections and scenarios. Step 2 of that workflow, Model Revenue, opens with this flag: "CRITICAL: This is the most important and detailed part of the model." The step calls for a revenue table by product or category of 20-30 rows, a table by geography of 15-20 rows, and a channel table where one applies. It comes after historical financials are extracted and before operating expenses are modeled.